`COMPOSE_FILE` must name every Compose file when a self-hosted Claude Managed Agents stack uses extra ones. The list is complete only if it includes `docker-compose.yml` itself and any `docker-compose.override.yml`, alongside the extra files. Export it in the terminal where you run Compose commands for a rollback or for restoring idle cleanup:

```bash
export COMPOSE_FILE=docker-compose.yml:docker-compose.egress.yml
```

A second variable, `COMPOSE_PROJECT_NAME`, is exported in the same terminal when the stack has a custom project name.